A client who spent a career at one company still holds a large block of its stock, spread over two accounts. Her advisor wants the review to show how big that holding is relative to everything the household owns.

Anthropic's Claude for Financial Advisors plugin handles this in the Flags section of the portfolio-rebalance-review skill's drift-analysis template. The item is labelled "Concentrated positions (above this review's 10%-of-household flag)". Any position above 10% of the household total is listed with its percentage and where it is held.

Each listed position is then described as within or outside the reference, meaning the standard the review measures against, such as an assigned model or target bands the advisor supplied. Where no such standard exists, the entry reads "no stated reference on file". If nothing exceeds 10% of the household, the item reads "none".